**Where to connect a Snowflake warehouse to Claude Tag**

With a Snowflake programmatic access token in hand, an admin still has to save it in Claude Tag before Claude can query the warehouse. Saving happens by clicking **Connect** on a completed Snowflake connect form. To reach that form, the admin opens **Organization settings > Claude Tag > Claude's connectors**, chooses **Add**, and picks **Snowflake** as the service.